**Q: I just created my Linked billing app and sent the link to a friendly customer, but they can't link it. I thought new apps were open right away?**

They aren't. With Linked billing, the Claude API beta that lets customers pay for Claude usage in your product through their own organization, every new OAuth app begins in testing. During that stage, linking is limited to the people on the app's **Test users** list.

If your customer isn't on that list, that explains what you're seeing. Add them to **Test users** to let them try it now. The restriction holds until you publish the app and it is live.